People who chat in WhatsApp, Slack, Messenger or Signal, or who handle their email in Gmail or Outlook, can still have Claude on iOS draft for them. Drafted messages can be handed to those messaging apps, and drafted emails arrive in the email app with both subject and body already filled in, ready for the person to check and send. This works through the Claude iOS app's support for compatible third-party apps, which sits alongside its support for the built-in Messages and Mail apps.